A Business Associate Agreement (BAA) and HIPAA readiness affect Enterprise Frontier Safeguards (EFS, in beta) differently on Claude Models on Google Cloud (Anthropic managed). A BAA with Anthropic, on its own, doesn't keep you from using EFS on this platform, although a BAA does rule out EFS on two other platforms. HIPAA readiness is stricter: an organization that has it turned on can't get EFS.